Telling the Claude API where a reusable part of the prompt ends is done on a content block. The developer picks the block that closes the stable portion and adds `"cache_control": {"type": "ephemeral"}` to it, which creates a prompt-caching breakpoint. System text blocks can carry the marker, and so can blocks inside a message, as in this JSON:

```json
"messages": [{"role": "user", "content": [
  {"type": "text", "text": "<product manual>", "cache_control": {"type": "ephemeral"}},
  {"type": "text", "text": "<today's question>"}
]}]
```

Here the manual ends at the breakpoint, and the varying question after it is left unmarked.